A podcast network has a tool that compiles a full year of listening statistics in one call. It usually returns quickly, but for popular shows it drags on, and the script Claude is running gives up waiting.

The app uses programmatic tool calling on the Claude API: Claude writes code in a code execution container (version `code_execution_20260120` or later), and that code pauses while the app executes each tool. When a result takes longer than about 4 minutes, the pending call raises a `TimeoutError` in the code.

Two measures on the developer's side help prevent this. First, put a timeout on the tool's own execution, so the backend stops a slow job and replies within the window. Second, consider splitting the long operation into smaller chunks. For the statistics tool, that could mean accepting a month as input, which lets the code request twelve short jobs.